"Performance Issues" is a troubleshooting checklist in tool-usage.md, the plugin-dev toolkit's mcp-integration guide to Model Context Protocol (MCP) tools in Claude Code plugins (anthropics/claude-plugins-official). It asks plugin authors to check four things: that queries are batched instead of sent as individual calls, that results are cached when appropriate, that no unnecessary tool calls are being made, and that calls run in parallel when possible. Two of the items are conditional, since caching applies only where it is appropriate and parallel calls only where they are possible.